Sofia needs to rename an API field that lives in both her team's server repository and its web client. She assumes this means two separate conversations with Claude and a lot of copying between them.

One Claude Code cloud session can cover both, because cloud sessions support multiple repositories. Where she picks them in the Code tab of Claude Desktop depends on the layout she has.

On the current layout, she first selects a cloud environment, and then chooses the repositories in the row under the prompt box. On the earlier layout, the repository choice is above the prompt box, and she adds a second one by clicking **+** beside the repository already selected. Sofia's app has the current layout, so she picks an environment under **Cloud** and selects both repositories below the prompt.